**Tool search and skills as deferral mechanisms**

Tool search on the Claude API keeps deferred tool definitions out of the model's context until the model loads the ones it needs. Skills apply the same idea to instructions, holding them outside the context until they are required. Both are ways to defer input, one of the approaches to giving the model less to read so that fewer uncached tokens add to time to first token.